**Q: Teammates keep uploading changes to our shared custom Agent Skill. In Python, how do I ship my revision and lock my calls to it?**

Create a version, then pass its ID as `version` in that Skill's entry under `container["skills"]`. With the Claude API's Python SDK:

```python
from anthropic.lib import files_from_dir

client = anthropic.Anthropic()

new_version = client.skills.versions.create(
    skill_id="skill_01AbCdEfGhIjKlMnOpQrStUv",
    files=files_from_dir("financial_skill"),
)

response = client.messages.create(
    model="claude-opus-5-6",
    max_tokens=4096,
    container={
        "skills": [
            {
                "type": "custom",
                "skill_id": "skill_01AbCdEfGhIjKlMnOpQrStUv",
                "version": new_version.id,
            }
        ]
    },
    messages=[{"role": "user", "content": "Use updated Skill"}],
    tools=[{"type": "code_execution_20250825", "name": "code_execution"}],
)
```

Upload the full folder, because omitted files aren't carried over. Setting `"version": "latest"` instead always picks up the most recent version, so an upload by anyone in the workspace would immediately change what your requests run.